**Session budget in Claude Managed Agents**

A session budget in Claude Managed Agents is an optional spend cap for one session, and it can be set only when the session is created:

```
budget: {"type":"limit","max_list_cost":{"amount":"2500","currency":"USD"}}
```

`amount` is a string of whole US cents, so this example caps spending at $25.00, and `USD` is the only accepted currency. Spend is priced at public list cost, covering tokens, web searches and running time, and not at your contracted price. The check happens between model requests, which means the session can overshoot by the request in flight.